**`refusal` comes from safety classifiers**

`refusal` is the Claude Messages API stop reason that safety classifiers return when Claude declines to generate a response. It is delivered in a normal HTTP 200 response and is not an error, so an application finds it by reading `stop_reason`. The same response includes a `stop_details` object, and that object identifies the policy category that triggered the refusal.

```python
if response.stop_reason == "refusal":
    print("Claude was unable to process this request")
```

The snippet uses the Anthropic Python SDK.